A paraplanner finished a Roth conversion analysis last month and closed the task in the firm's client database, yet the meeting recording tool still shows the request as open. She doesn't want the advisor to think the work is outstanding. The `/pre-meeting` skill in Anthropic's Claude for Financial Advisors plugin covers this with its "One item, one row" rule, and uses a Roth conversion analysis as its own example.

When an action item from the meeting-intelligence tool (for example Zocks) and a CRM task describe the same underlying thing, Claude merges them into a single line in the prep document and uses the CRM's status. The skill says never to list the item twice just because it appears unresolved in the meeting-intelligence tool and resolved in the CRM.